**I set `terminalTitleFromRename` to `false` so Claude Code would leave my tab title alone, but it keeps changing. Why?**

That key doesn't turn title updates off. All `terminalTitleFromRename` decides is which of two titles the tab carries after you name a session with `/rename` or `--name`: with `true` it shows your session name, and with `false` it keeps the title Claude Code generates from the conversation. Either way, Claude Code is still the one setting the title.

What you want is `CLAUDE_CODE_DISABLE_TERMINAL_TITLE`. Give it the value `1`, and Claude Code stops updating the terminal title entirely.